A city aquarium's engineer lets staff in claude.ai query an internal animal-care scheduling server, then starts a wiki page titled "Finished production setup" by pasting in the install commands unchanged.

That title promises too much. The Helm chart steps for an MCP tunnel in Claude Enterprise, which links claude.ai to MCP servers inside a private network, yield a reference deployment. The aquarium remains responsible for adapting it to its own security requirements.

The wiki page can record the choices that are the team's to make. The stack's proxy doesn't authenticate its caller, and the chart's NetworkPolicy blocks ingress only if the cluster's network plugin enforces it, so someone must check that. An `allowed_ips` list under `upstream` should hold the narrowest IPv4 ranges covering the routed servers. The team also reviews the rendered manifests and confirms that each `image` has a digest it verified.